**Local deletion versus data stored by Anthropic**

Data on the local computer and data stored by Anthropic are separate, and one Claude Code deletion command reaches only the first. Its wording was changed on October 26, 2026, in Claude Code 2.1.311, to tell users that whatever Anthropic stores is outside what it removes. The command is:

```
claude purge
```